Suppose a tool renames every workspace in a Claude Platform organization to match a naming convention. The default workspace needs separate handling: its `wrkspc_` ID is valid input for both Get Workspace and Update Workspace, yet Update Workspace rejects any new name for it. Whether the tool meets that workspace in its listing step depends on one parameter, because List Workspaces includes it only with `include_default=true`.